**Q: My overnight agent on the Claude API works with no sense of how much room it has left. I'd like the model itself to ration its work against a limit. Which feature do I want?**

Task budgets. With a task budget, the model sees the budget and paces its work to it. Two conditions apply: the feature needs a beta header, and it works only on supported models, so confirm that your agent's model is on the list. For an unattended overnight job, also read two definitions before choosing a number: what a task budget counts, and what happens when the budget runs out. Both definitions, along with the header and the model list, are at `https://platform.claude.com/docs/en/build-with-claude/task-budgets.md`.